# Decision guide: which shortcut to press on a Claude Code permission prompt

Claude Code has several shortcuts for permission prompts that differ in what they approve and for how long. Start from what the prompt shows.

**A `Blocked by auto mode` prompt, and you want the command to run this one time.** Press Ctrl+X O. This is `permissionPrompt:allowBlockedOnce`, which picks the `allow once` option for the displayed command. It needs v2.1.345 or later.

**The same prompt, and a lasting approval is acceptable.** Press Ctrl+X Y, the default for `permissionPrompt:allowBlocked`. It allows the displayed command, and if the prompt offers `always allow` or `allow for this session`, that is the option it chooses. It also needs v2.1.345 or later.

**A file permission prompt for an action you want allowed for the rest of the session.** Press Shift+Tab, the default for `confirm:cycleMode` in the `Confirmation` context. It selects the session-wide option when the prompt offers one and no comment field is open. With a comment field open, the key closes that field.

**A prompt you think should not have appeared.** If it shows the `report unwanted prompt` hint, press Ctrl+X R or Ctrl+X Ctrl+R to run `permissionPrompt:reportUnwanted`. Reporting is not an answer, so the prompt goes on waiting for your decision. The action needs v2.1.335 or later, and the Ctrl+X Ctrl+R default arrived with v2.1.337.

To change the keys for any of the three `permissionPrompt:` actions, edit `~/.claude/keybindings.json` in the `PermissionPrompt` context and put Ctrl or Alt on the first key. For `permissionPrompt:reportUnwanted`, only letter keys may be used.